**Who holds the key that signs ceilings in openshell-policy? And what about the Docker socket?**

In the openshell-policy design for Claude Managed Agents, from anthropics/claude-quickstarts, a ceiling is the signed file stating the most network access a kind of agent, its profile, may ever hold. The ceiling signing key belongs to the policy owner. It can change what a profile may ever hold, and it never reaches any machine that runs agents. The Docker socket is a different kind of credential: it grants everything on the host. The OpenShell gateway and the operator hold it, and it never reaches a sandbox.